On his first day, Idris clones the team repository, moves into the `frontend` folder and starts Claude Code. Everyone else has the room booking tools, but for him they fail to connect.

The team shares an MCP server, a program that gives Claude tools, at project scope: the committed `.mcp.json` holds the start command `uvx --from "mcp[cli]==2.4.0" mcp run path/to/server.py`. Claude Code runs that command on Idris's computer, so he needs three things:

- uv installed, because it provides `uvx`.
- The booking API that the server calls, running.
- `claude` started in the repository's root folder.

The last one is his problem. The path is relative, so from a subfolder Claude Code looks for `path/to/server.py` inside that subfolder, and the MCP server fails to connect. Idris exits, returns to the root folder and starts `claude` again.